**Q: I just inherited an Agility CMS site and honestly have no idea how its pages are laid out. Can Claude show me around, and maybe add a new page once I know where it should go?**

The Agility CMS plugin from the Claude marketplace has a skill for this, named `build-pages`. It explores and changes the page structure of an Agility CMS site.

For looking around, it is used when you want to see the page tree or sitemap, or to read a page. For making changes, it handles tasks such as creating a page or a folder and adding components, also called modules, to a page. The plugin works with your own Agility account permissions.